**Q: Someone told me a HubSpot employee built an entire internal training hub with Claude Cowork in about three hours. True?**

That matches what he reported. Tim B., Principal AI Technical Specialist at HubSpot, needed an internal AI enablement hub for the blog team, with walkthroughs, prompt frameworks, Loom tutorials and a polished UI. He said that kind of project normally takes weeks of wrangling across HubSpot's scattered doc infrastructure. He built it instead as a Claude artifact on HubSpot's enterprise plan, gated to HubSpot by default, using skills he built and iterated on in a single Cowork session. The full V1, meaning the first version, took about 3 hours by his account.